Ten minutes before a demo, a craft brewery's developer discovers that the keg-tracking vendor turned his agent away because of a setting on the vendor's side. He fixes the setting, opens a brand-new session, and the agent still can't use the vendor's tools.

His agent uses a `wag` credential, a workload authorization grant in Claude Managed Agents (beta, available by request) that lets it call an MCP server as itself. The usual retry after a failure is to send the session another message. A refusal adds a delay: once the authorization server refuses a grant, Anthropic backs off before sending another, and the backoff applies to new sessions as well.

To request a new token immediately, he replaces the credential. He records its current values, archives or deletes it, and creates a new one. Recording comes first because archiving leaves `scope`, `aud_tenant` and `issuer` without values.